The maintainer of a recipe-tagging service calls Claude Fable 5.2 through the Messages API and has never configured how hard the model works. The tags are accurate, but the monthly bill is higher than she wants, and she does not know what level her requests have been using.

The relevant control is effort, a per-request level that trades cost for intelligence. On the Messages API, Claude Fable 5.2 defaults to `high`, so that is her baseline. When costs are too high and quality is fine, Anthropic's advice is to try lower effort on the model already in use. She can run her own recipes at a lower level and compare the results against `high`.

Defaults vary between models. Claude Opus 5.5 and Claude Haiku 5.5 default to `medium`, so `high` should not be assumed for them.